**Reading the error code `organization_mcp_servers_disabled`**

`organization_mcp_servers_disabled` reports that two conditions held together on a Claude Messages API request. First, the request included `mcp_servers`, the parameter of the beta MCP connector that lists remote Model Context Protocol servers. Second, the organization's **Allow access to the MCP connector** setting was off. The code therefore points to an organization-level choice made by an admin on the **Capabilities** page of the Claude Console. That setting is available only on the Claude API, Claude Platform on AWS, and Claude Models on Google Cloud (Anthropic managed).